**Zoom OAuth meeting scopes**

`meeting:read`, `meeting:write` and `meeting:write:admin` are the common Zoom OAuth scopes that cover meetings, according to the authentication-flows guide in the partner-built Zoom plugin for Claude. Scopes are the permissions an app requests. The first grants reading of meeting data, the second allows creating and updating meetings, and the third extends creating and updating to any user's meetings.